Anthropic's AI-native SDLC playbook closes the feedback loop for UI work with a visual check. It calls a way for Claude to see the result crucial, and names two options: a browser tool or a screenshot utility wired in via MCP. The engineer also supplies the mock. Claude can then iterate through four steps, which are implement, screenshot, compare and adjust. According to the playbook, two or three rounds is normal, and the result should improve with each one.